Claude Code, Anthropic's agentic coding tool, works from the terminal and can implement optimizations directly across multiple files of a project. Anthropic's article "Optimize code performance quickly" (October 6, 2025) calls this terminal integration essential for a particular class of changes. The class covers optimizations that touch database schemas, API contracts, or caching layers.